Mirela, a platform engineer at a logistics company, wants the newest build of the proxy that her coding sessions work through. She has been looking for a separate proxy binary to copy over the old one by hand.

Her server runs the self-hosted Agent Proxy for Claude Code, and she updates it by updating its Claude Code. Each Claude Code version pins exactly one proxy version together with that version's SHA-256 hash. Claude Code downloads the pinned version when it's missing and refuses one whose hash differs, so a hand-copied file with another hash would be rejected.

Timing matters as well. The Agent Proxy changes version only when it restarts, so after Mirela updates the proxy's Claude Code, the running proxy stays on its current version until she restarts it.